# Incident review: a burst of 429 responses in a TypeScript tagging job

**System.** A nightly job labels product descriptions by calling `client.messages.create()` through the Anthropic TypeScript SDK with model `claude-opus-5-6`.

**What the team saw.** Some calls took longer than usual and then succeeded, while a few threw errors. The logs held only error messages.

**What was happening.** The Claude API was answering some calls with 429 Too Many Requests. That status is on the SDK's automatic retry list, together with 408 Request Timeout, 409 Conflict, 5xx server errors, connection errors and timeouts. The extra latency was the pause between attempts: the SDK waits for the period named in the response's `retry-after` header, and without that header it applies a short exponential backoff. The status code is not always decisive, because a response carrying `x-should-retry` (`true` or `false`) is retried or not according to that header.

**Fix.** The job now records more on both paths:

```typescript
try {
  const message = await client.messages.create({
    max_tokens: 1024,
    messages: [{ role: "user", content: "Tag this product: steel kettle" }],
    model: "claude-opus-5-6"
  });
  console.log("ok", message._request_id);
} catch (err) {
  if (err instanceof Anthropic.APIError) {
    console.error(err.status, err.headers?.get("retry-after"));
  }
  throw err;
}
```

The `?.` is required: `status` and `headers` describe the response, so both are `undefined` when none arrived.

On success, `_request_id` holds the value of the `request-id` response header, and it is the identifier to include when reporting a request to Anthropic. The property sits on the top-level returned object only. Nested objects and messages assembled from a stream do not carry it.